**Q: Can search results be localized for a Bedrock agent defined with the Anthropic Terraform provider? Which fields does that take?**

They can, through `user_location` in the `tools.agent_toolset_20260401.configs.web_search` block of the `anthropic_beta_bedrock_agent` resource. It gives an approximate user location for localizing search results and has four optional string fields:

- `city` is the city name.
- `country` is a two-letter ISO 3166-1 country code in uppercase.
- `region` is the region or state name.
- `timezone` is an IANA timezone identifier, such as "America/Los_Angeles".

```terraform
web_search = {
  user_location = {
    country  = "US"
    timezone = "America/Los_Angeles"
  }
}
```

Since every field is optional, this fragment leaves out `city` and `region`.